A data-science notebook plugin shows generated code cells filling in live. Its author hard-coded a check that enables this only for model IDs containing "opus", "sonnet" or "haiku". A user who selects `claude-fable-5-1` gets a blank cell until generation ends.

The check is too narrow. The live view depends on fine-grained tool streaming, the Claude API feature that delivers a tool's input without server-side buffering or JSON validation. Beyond the supported Opus, Sonnet and Haiku models, it works with seven more:

- Fable: `claude-fable-5-2`, `claude-fable-5-1` and `claude-fable-5`
- Mythos: `claude-mythos-5-2`, `claude-mythos-5-1`, `claude-mythos-5` and `claude-mythos-preview`

The author adds these IDs to the check, so the code-cell tool carries `eager_input_streaming: true` on streaming requests to them. The plugin still guards its parse, since the input can be partial or invalid JSON.